`Upload` is the name to remember for adding a file to the Claude Files API from Go. The method sits under `client.Files` in the Claude API Go SDK and accepts a params struct called `anthropic.FileUploadParams`. It is not named `New`, and it is not named `Create`. The call requires SDK 1.65.0 or later and sends no beta header, since the Files API is out of beta.

```go
meta, err := client.Files.Upload(ctx, anthropic.FileUploadParams{
    File: anthropic.File(f, "notes.txt", "text/plain"),
})
```

The variable `f` holds the opened file.